**Decision guide: which `Query` method fits the change?**

The TypeScript Agent SDK's `query()` function returns a `Query` object. Pick a method by what needs to change.

**Behavior of the running session.** Use `setModel(model?)` for the model and `setPermissionMode(mode)` for permissions. Use `applyFlagSettings(settings)` for anything else in `Settings`, since it accepts any key with either its value or `null`. The `effortLevel` key takes `'low'`, `'medium'`, `'high'`, `'xhigh'`, `'max'` or `null`. All three methods are limited to streaming input mode.

```typescript
await q.applyFlagSettings({ effortLevel: "xhigh" }); // q is a Query
```

**A value that should outlast the session.** Call `updateSettings(source, settings)` with `'localSettings'` or `'userSettings'`. It writes one allowlisted key and needs SDK v0.3.257 or later.

**Thinking.** Prefer the `thinking` option. `setMaxThinkingTokens()` still exists and takes a number or `null`, but it is deprecated.

**Plugins, skills or output styles.** Each has a reload method: `reloadPlugins(options?)`, `reloadSkills()` and `reloadOutputStyles()`. Only the first takes options, which are `holdOnCacheImpact` (a boolean) and `addPlugins` (an `SdkPluginConfig[]`).

**Files.** `readFile(path, options?)` accepts `maxBytes` and an `encoding` of `'utf-8'` or `'base64'`, and callers must handle a `null` result. `seedReadState(path, mtime)` takes a path and a numeric `mtime`. To restore files to their state at a user message, call `rewindFiles(userMessageId, options?)`, optionally with `{ dryRun: true }`, after enabling `enableFileCheckpointing: true`.

**Work in progress.** `interrupt()` interrupts the query, in streaming input mode only. `stopTask(taskId)` targets one task, `backgroundTasks(toolUseId?)` resolves to a boolean, and `streamInput(stream)` accepts an `AsyncIterable<SDKUserMessage>`. `close()` returns plain `void`.